# Troubleshooting: Claude Code commits without running your `verify` or `simplify` skill

**Symptom.** You have a skill named `verify` or `simplify`, but Claude in Claude Code commits without running it first.

**Expected behavior.** In Claude Code v2.1.286 or later, a session that starts with a skill of either name in place gets an addition to its commit instructions: Claude is told to run that skill right before each commit. Changes to docs or tests are exempt, so a README-only commit that skips the skill is not a fault.

Work through these checks in order.

1. **Version.** Releases older than v2.1.286 lack the feature.
2. **Timing.** The conditions below must hold at the start of the session. If you added the skill midway through, start a new session.
3. **Location.** The skill must load from the enterprise, personal or project location. A file in `.claude/commands/` with the same name qualifies under the same rule. Three sources don't count: bundled skills, plugin skills, and skills from your claude.ai account. The `/verify` skill that ships with Claude Code is bundled, so it does not trigger the instruction.
4. **Invocation.** Claude has to be able to invoke the skill itself. Open the YAML frontmatter at the top of `SKILL.md` and look for this line:

   ```yaml
   disable-model-invocation: true
   ```

   That line, or any other way of stopping Claude from invoking the skill, means Claude never receives the instruction.
5. **Git instructions.** Check whether `includeGitInstructions` has been turned off. Doing so removes the run-before-commit instruction along with the rest of Claude Code's built-in commit and PR instructions.

After fixing a cause, begin a new session and have Claude commit a change to application code, not to docs or tests.